**`npm publish --access public` for an MCP server**

`npm publish --access public` publishes the package of a TypeScript Model Context Protocol (MCP) server to npm, which must happen before the server is listed in the MCP Registry (currently in preview). The `mcpName` verification property is added to `package.json` ahead of this command. The distribution files are built first, and `npm adduser` authenticates to npm if necessary:

```bash
# Install dependencies
npm install

# Build the distribution files
npm run build

# If necessary, authenticate to npm
npm adduser

# Publish the package
npm publish --access public
```